**Rows 6 and 7: `completed` activities with a `null` attestation**

In the Compliance API's daily Security posture check, rows 6 and 7 cover an `attested`, `changed`, or `renewed` activity with `completed` whose endpoint entry has a `null` `attestation`. Row 6 (Look into) fits when `created_at` is later than your first run and, on the first run comparing the activity, `status` is `failed` with a `current_value`. The Security posture page may show a failing check as Passed, so flag it with no wait. Otherwise row 7 (Expected) fits if `status` is neither `not_attested` nor `failed` with a `null` `current_value`. The response never shows that attestation.